**Q: The brackets built into tax-season-organizer are tied to one specific year, aren't they? What if I need a different year?**

Yes. The brackets, wage base and due dates in the skill's `reference/calculation-assumptions.md` are 2025 figures. This skill from Anthropic's small-business plugin tells Claude to name the tax year in every output. When preparing any year other than 2025, Claude is to say so loudly before showing a single number, and then either cite current figures from IRS.gov or ask the owner. The instruction on filling gaps is absolute: "Never invent a bracket, a wage base, or a due date."